**Local forwarding proxy for password-protected proxies**

A local forwarding proxy, such as Cntlm or Px, runs on the device and authenticates to the corporate proxy. Claude Desktop on 3P needs one when the corporate proxy requires a username and password, because neither the app, the agent (the Claude Code engine), nor the built-in GitHub connector's server can prompt for them, and requests fail. Once the local proxy is running, point the OS proxy settings or the `egressProxyUrl` managed configuration key at it. That key requires Claude Desktop 1.44121.1 or later.